Before approving Claude for the incident channel, a finance partner asks the infrastructure team a blunt question: will this thing burn money all night checking on systems that are fine?

Anthropic's oncall-kit, a reference implementation, says that standing work (jobs that run on a schedule or a trigger) is where agent token spend lives, and that the kit is built to keep that spend low. Its `templates/routines.md` lists how. The handoff runs weekly. The routine that watches alert channels is event-driven, so it costs nothing when nothing fires, and a storm of alerts is batched into one triage. There are no fast-polling items. After a fix goes in, verification is three bounded checks, not a polling loop that keeps running.

The team can answer that the alert watcher spends nothing on a night without alerts, and that a noisy burst produces one triage instead of one per alert.